Warn the member before repeating a lost-device sign-out in Claude Enterprise, because sessions they opened after the first attempt will end too. Two conditions call for a repeat: a sign-in recorded after the first request in the audit log export or Activity Feed, or a sign-in to an app such as Claude Code that was under way. After 5 minutes, resend the beta Admin API request `POST /v1/organizations/users/{user_id}/sign_out`. If that isn't possible, run the **Sign out everywhere** action again.